Deterministic checks and researcher-style reasoning are two different ways of examining code for security problems. Static analysis, dependency scanning, and code review supply the deterministic checks. Reasoning about code as a human security researcher would is what the Claude Security plugin adds in Claude Code. Because the two approaches complement each other, a team that installs the plugin should keep its current source-code security tools and run everything together instead of retiring them.